**My Claude plugin validation report has an item marked "Blocking." Can I submit anyway and fix it in the next commit?**

No. In the Claude plugin directory's validation report, **Blocking** is the label for a finding with the Blocks result, and the developer portal won't let you submit the plugin while that finding stands. You have to fix the problem and validate again. Because a report covers only the commit that validation read, push your fix and then select **Re-validate** on the **Source** step of the same form. When the new report shows no **Blocking** findings, you can continue to submission. Other results, such as a Warning, do let you submit without a fix.